The dcf-model skill in Anthropic's financial-services GitHub repository (model-builder plugin) gives Claude typical ranges for operating expenses when it builds a discounted cash flow model. Each range is a share of revenue. Sales & Marketing typically runs 15-40%, depending on the business model. Research & Development is typically 10-30% for technology companies. General & Administrative is typically 8-15%, and the skill notes that this line shows leverage as a company scales.